Two students in a robotics club each have an M5StickC Plus running the desk pet firmware from Anthropic's claude-desktop-buddy repository, and both want the frog on it. One prefers using the mouse. The other has a USB cable plugged in and a terminal open.

The frog is the bufo character pack, a folder named `characters/bufo` that holds fifteen GIFs and a manifest mapping them to the pet's seven states. It can be installed in two ways, so each student has a route. The first drags the folder onto the Hardware Buddy window, which installs it. The second flashes the pack over USB by running the repository's script with the folder as its argument:

```bash
python3 tools/flash_character.py characters/bufo
```

Only one of the two methods is needed.